Registered, doing no work, and with a sandbox already being provisioned: that describes a Claude Managed Agents session, in the beta, just after a create request that carried no events. The agent begins only once the application sends the session an event. Because provisioning of the environment's sandbox got underway when the session was created, the first tool call does not have to wait on it. The create request field whose absence produces this state is `initial_events`, which Java and PHP spell `initialEvents` and which C# and Go spell `InitialEvents`.